**Listing a memory store's memories from Terraform**

To read the list of memories in a memory store from a Terraform configuration, you need a single piece of information: the store's ID, which begins with `memstore_`. That ID goes into the `memory_store_id` argument, and nothing else has to be set. The data source that takes it is `anthropic_beta_bedrock_memories`, part of Anthropic's Terraform provider (`anthropics/anthropic`). The provider is public beta software, so breaking changes may require updates to your configuration.

```hcl
data "anthropic_beta_bedrock_memories" "store" {
  memory_store_id = "memstore_..." # the only required argument
}
```